**Tired of holding a key for every copy**

A support engineer copies from the terminal dozens of times a day and always wants the terminal's own selection. He values the steady display of Claude Code's fullscreen rendering, a research preview, but holding a modifier key for each drag wears on him. Setting `CLAUDE_CODE_DISABLE_MOUSE=1` opts out of mouse capture:

```bash
CLAUDE_CODE_NO_FLICKER=1 CLAUDE_CODE_DISABLE_MOUSE=1 claude
```

His terminal now handles selection natively. Flicker-free rendering and flat memory use remain, and so does keyboard scrolling with `PgUp`, `PgDn`, `Ctrl+Home` and `Ctrl+End`. Four things are lost inside Claude Code: clicking to position the cursor, clicking to expand, clicking URLs and scrolling with the wheel. If he wants to keep the wheel, `CLAUDE_CODE_DISABLE_MOUSE_CLICKS=1` is the variable to set instead.